**Onboarding letter: how our Claude API chat backend changes Claude's instructions mid-session**

Welcome to the team. One habit in our codebase surprises new people: once a session starts, we never touch the top-level `system` field, even when the operator's instructions change.

The reason is prompt caching. The Claude API caches a prompt as a byte-exact prefix, and `system` comes ahead of every message. Rewriting it changes the prefix in front of the whole conversation, so each turn we had cached gets re-processed uncached. An entry with `role: "system"` appended to `messages` sits behind the history instead, and the cached prefix survives.

Our backend runs Claude Fable 5.1 on a platform that supports these mid-conversation system messages; both the model and the platform have to support them. When a user turns on terse replies, the request body looks like this, with `system` byte-identical to the previous request:

```json
"system": [{"type": "text", "text": "<stable core>", "cache_control": {"type": "ephemeral"}}],
"messages": [
  ...history,
  {"role": "user", "content": "..."},
  {"role": "system", "content": "Terse mode enabled - keep responses under 40 words."}
]
```

We use the same channel for any operator instruction that shows up late: mode switches like this one, refreshed context, and state our app injects dynamically. Keep the content to text, because that is all it accepts.

Older code of ours wrapped such instructions in a `<system-reminder>` block inside the user turn. That version cached equally well, so caching was not why we left it. Text in user or tool content can be forged by anything that writes to user-visible input, such as a pasted message imitating our reminder. The `role: "system"` entry is the operator channel that such input cannot spoof, so please route new instructions through it.